Speakers in the Guest Lecture: Leadership in Engineering series express their own views, which are not Anthropic's. One session in that series features Will Larson, the CTO of Imprint, and can be watched on demand through claude.com. The title of Larson's webinar is "How to Roadmap with Decisions Rather Than Dates."